**Claude Duet and Claude projects**

Claude Duet can work with a user's Claude projects, the self-contained workspaces that have their own chat histories and knowledge bases. The user decides which projects Claude Duet is able to see. One limit applies to classic projects, meaning projects on the earlier version rather than the new version that is in beta: Claude Duet can't message classic projects.